A spreadsheet of guessed numbers is what a nonprofit's developer uses to forecast spending on an agent that looks up grant deadlines on foundation websites. She types in "6,600" for the browsing overhead, but she has switched some members off, and she no longer trusts the cell.

Two measurements on Claude Platform replace the guess. Before she sends anything, the token counting endpoint can estimate the size of a request that declares the browser use tool, `browser_toolset_20260801`. After she sends the Messages API request, the `usage` field in the response gives the exact count for it. The published figure of about 6,600 input tokens holds for the default members, and it moves when optional members are enabled or others are disabled with `configs`. Her forecast column should come from the token counting endpoint, and her actuals column from `usage`.